An estimator's plant has just linked its Infor M3 ERP to Claude. She starts pricing a job and expects past quotes, standard costs and routings to arrive through the new connection.

They will not. Infor M3 is one of two ERP options for the Claude for Manufacturing plugin, the other being Oracle NetSuite, and M3 gives the plugin no standard cost, no quote history and no routings. The plugin also only reads from M3.

The skills do not hide this gap. They say that the data is unavailable from M3 and use their fallbacks. Anyone who needs to understand those fallbacks can look at the plugin file that covers them:

```
shared/erp-connectors.md
```